The 2026 Agentic Coding Trends Report from Anthropic identifies eight trends that the company predicted would define agentic coding, or coding done with AI agents, in 2026. Anthropic's own experiences working with customers inspired the report. It states that the predictions reflect what Anthropic was seeing with customers, that they are not certainties, and that they are offered as a framework for thinking about the year ahead.